**Bulk-removing files from a project in the new projects experience. After a 429 with `retry-after: 1`, one-second retries keep failing. What am I missing?**

You are likely exhausting the Compliance API's delete budget, which belongs to your parent organization and applies on top of the shared request limit. Two calls draw on it:

- `DELETE /v1/compliance/apps/projects/{project_id}` on a project in the new projects experience
- `DELETE /v1/compliance/apps/chats/files/{claude_file_id}` on one of that project's files

A 429 from the delete budget carries `retry-after: 1`, and that value is only a minimum wait. It doesn't promise that the next attempt will be accepted one second later. When the 429 repeats, lengthen the pause exponentially between attempts. These deletes also consume the shared limit of 600 requests per minute.